To make Claude Desktop 3P demand a restart the moment it detects a configuration change that needs one, an administrator enters 0 hours. To give users more time than the usual 24 hours, the administrator enters a larger number, up to a maximum of 336. Either value goes into **Configuration relaunch window**, found on the Enterprise Admin Console's **Telemetry & updates** page.